Axe Accessibility, Deque's plugin for coding agents in the Claude marketplace, currently powers two kinds of work. The first is the Axe MCP Server workflow, written as scan -> remediate -> verify. The second is a set of guided tests, run on request, for keyboard access, interactive elements and modal dialogs. The listing adds that this scope is "expanding over time."